An `error_code` that begins with `resumption_` in the Claude API's beta Messages API points to one of five error details objects. The code `resumption_request_changed` belongs to `BetaResumptionRequestChangedErrorDetails`, and `resumption_token_check_unavailable` belongs to `BetaResumptionTokenCheckUnavailableErrorDetails`. The remaining codes, `resumption_token_invalid`, `resumption_token_required` and `resumption_token_unusable`, belong in that order to `BetaResumptionTokenInvalidErrorDetails`, `BetaResumptionTokenRequiredErrorDetails` and `BetaResumptionTokenUnusableErrorDetails`.